**Access that survives a sign-out**

An API key that is still valid after a member was signed out of Claude is expected behavior. The same holds for the member's Claude Code cloud sessions and routines, and for any OAuth token that was not issued for the organization that requested the sign-out. All of these fall outside the scope of Sign Out User, the Claude API endpoint `POST /v1/organizations/users/{user_id}/sign_out` that Claude Enterprise organizations can use in beta.